# Before and after: request settings for a Claude Sonnet 5.6 coding assistant

A coding assistant with a narrow job, such as fixing failing lint rules, matches what Claude Sonnet 5.6 (`claude-sonnet-5-6`) is for: well-scoped coding, agent, and enterprise workloads, where it gives the best combination of speed and intelligence. Three settings from its Claude Sonnet 5.5 configuration need attention.

## Thinking

The old request disabled thinking:

```text
thinking: {"type": "between_tools"}
```

Claude Sonnet 5.6 returns a 400 error for it, and the message begins `"thinking.type.between_tools" is not supported for this model.` No other off switch exists, because this model applies adaptive thinking to all requests. The new request either states the mode or drops the field (named `Thinking` in C# and Go) altogether:

```text
thinking: {"type": "adaptive"}
```

## Effort

Code that ran with thinking off should move to adaptive thinking at `low` effort, and that level must be chosen deliberately. Left unset, effort is `medium` on Claude Sonnet 5.6, compared with `high` on Claude Sonnet 5.5.

## Schemas

The assistant's edit tool uses strict tool use, and one property in its schema carries `nullable`. That keyword isn't part of JSON Schema. Claude Sonnet 5.6 answers most such keywords with a 400 error under strict tool use and structured outputs alike, including ones that Claude Sonnet 5.5 tolerates, so it gets removed or replaced. A valid schema still needs a failure path: in rare cases a nonmatching Claude Sonnet 5.6 response ends with the new stop reason `schema_enforcement_failed`, which Amazon Bedrock replaces with an error.